An attestation for a security control on the Security posture page can be saved with an end date. In the Activity Feed of Anthropic's Compliance API, the day on which it is due to end appears as an ISO 8601 date in UTC, in the `review_date` field of the `org_security_control_attestation_updated` activity. An activity without that field describes an attestation that was either cleared or saved with no end date.